**Decision guide: which connector path fits your tunneled MCP server?**

In Claude Enterprise, an MCP server reached through an MCP tunnel becomes available through one custom connector in claude.ai. A *route* is a named mapping in the tunnel's proxy config to an internal server. The connector URL is built from the route name, the tunnel domain shown on the tunnel's page, and the server's path, for example `https://docs.abc123.tunnel.anthropic.com/mcp`. If you are adding another install of an existing tunnel, servers that already have a connector need nothing new.

First ask where the OAuth authorization server is. If it is outside your network and no source-IP allowlist on it blocks Anthropic, use the standard steps. Otherwise, find your row.

| Authorization server's state | Action |
| --- | --- |
| The tunnel has no route to it | Set up OAuth sign-in through the tunnel instead of the standard steps |
| It has a route, without split metadata | Set the Tunnel OAuth configuration instead of the standard steps |
| It has a route and split metadata | Check the MCP server's metadata document, then use the standard steps |

For the last row, open the MCP server's `/.well-known/oauth-protected-resource` and look at `authorization_servers`. The hostname of the authorization server's route has to be listed, or sign-in can fail. Edit the document if it is missing.

**Standard steps.** You give an Owner the connector URL, the authentication settings to pick, and an OAuth client ID if there is one. The Owner opens **Organization settings > Connectors**, clicks **Add** or **Add connector**, and selects the custom connector option, choosing **Web** if a type is requested. After entering the URL, name and authentication settings, the Owner clicks **Add** with **Tunnel OAuth configuration** left off.